**MCPs / Connectors and Enterprise Search ("Ask Your Org")**

MCPs / Connectors and Enterprise Search, also called "Ask Your Org," are both available to use in Claude Enterprise. Sending data to third parties through either one isn't covered under Anthropic's Business Associate Agreement (BAA). Administrators who enable these features are responsible for ensuring that their workforce uses them in compliance with applicable legal obligations.